**Which accounts can request Red Team Access or Specialized Access**

Only a Claude Console or Claude Enterprise organization can be the starting point for a Red Team Access or Specialized Access application, the two tiers for authorized offensive testing in Anthropic's Cyber Verification Program (CVP). The person applying acts for an organization, and organization is not limited to companies: nonprofits, universities, government teams, and other organizations belong here too. In the Verification Portal, all of these applicants select business verification rather than individual verification.